The JWT-SVID, a signed JSON Web Token that carries a workload's SPIFFE ID, reaches an Anthropic SDK by one of two routes when the workload calls the Claude API through Workload Identity Federation. In the first, the spiffe-helper sidecar keeps the token in a file and the SDK reads it. In the second, the application gives the SDK a token provider that fetches the token from the SPIFFE Workload API. The file route takes the least code and works in every SDK language, while token providers are unavailable in the Java SDK.